Years ago, a birdwatching app's developer wrote a small page-fetching tool and called it `browser`, alongside a camera tool called `zoom`. Now full web navigation is being added to the same Claude API request, and the question is which names collide.

Adding the browser use tool (`browser_toolset_20260801`) reserves one name: no other entry in `tools` can be named `browser`, so the old fetcher needs renaming. A request can also hold only a single browser toolset entry.

The camera tool can stay as it is, even though `zoom` is also a browser member. A custom tool or a computer toolset member may share a member's name, such as `zoom` or `screenshot`, because Claude's calls are told apart by `toolset_name`. Browser calls arrive with `"toolset_name": "browser"`, so the dispatcher should check that field together with `name` before choosing a handler.